Spin/Rotate is the concept in Anthropic's slack-gif-creator skill for turning an object around its center in a Slack GIF. It uses the rotate method of PIL, the Python imaging library installed as `pillow`, with bicubic resampling:

```python
image.rotate(angle, resample=Image.BICUBIC)
```

A wobble uses the same call. The difference lies in how `angle` changes between frames: a sine wave drives it instead of a linear progression.